**I'm new to API design and my company has a pile of existing APIs plus its own rules for how specs should look. Could the Swagger plugin for Claude help me write a new one, find what already exists, and check it against our rules?**

According to its listing in the Claude marketplace, Swagger covers all three. It can generate APIs from natural language, so you describe what you want in ordinary words. It can explore and search your API library with full context, which helps you see what your company has already built. It can also validate specifications against organizational governance policies, meaning the rules your organization sets for its APIs. These are the listing's own claims about Swagger.